A climbing gym wants an agent to post next week's class schedule in its booking program, which opens on a sign-in form. The owner asks how to hand over the account.

With Claude's computer use tool, the username and password go in the prompt inside XML tags such as `<robot_credentials>`:

```
<robot_credentials>
username: schedule-bot
password: example-password
</robot_credentials>
Sign in, then publish next week's class schedule.
```

This step carries a warning. Using computer use within applications that require a login increases the risk of bad outcomes from prompt injection, where text the agent encounters is taken as instructions. Before giving a model such as Claude Opus 5.5 any login credentials, the developer should review Anthropic's guidance titled "Mitigate jailbreaks and prompt injections" and decide with that risk in view.